Halfway through a long subtitling job, a translation bureau's home-built agent loses access to its glossary MCP server. The server uses OAuth, and the access token that a developer copied in by hand has expired. The team is moving to Claude Managed Agents and wants this to stop happening.

The fitting tool is a vault, the Claude Managed Agents (beta) store for credentials that Anthropic manages on the developer's behalf. A vault accepts MCP credentials in two forms. The OAuth form comes with auto-refresh. The other form is a static bearer token, which is a fixed value. Since the glossary server uses OAuth, the bureau should save its login as an MCP OAuth credential and reserve the static form for servers that issue a fixed token.

The credential is created with `POST /v1/vaults/{vault_id}/credentials`, and the vault reaches the session through `vault_ids`.